**Claude Code's own configuration on an SSH host can't hold a managed server's copy**

Claude Code's own configuration on an SSH host, such as the SSH user's `~/.claude.json` or a project's `.mcp.json`, is not a place to copy a Claude Desktop managed MCP server in order to run it on the host. An SSH remote session never loads a server from that configuration if it has a managed server's name. The session also shows no message about it.